"My container has no monitor attached, so what exactly would Claude be taking screenshots of? I'm trying the computer use tool (`computer_toolset_20260801`) on the Claude API and I'm stuck before writing a single handler."

It needs a display, but the display can be virtual. Setting up the computing environment is the first implementation step, and there are two ways to do it: create a virtual display, or connect to one that already exists. The typical choice is Xvfb (X Virtual Framebuffer), and similar technology works too. Computer use is a client toolset, meaning your application runs every call in an environment you control. When Claude requests `screenshot` or `left_click`, your code performs that action against the display you set up and returns the result.